One million input tokens plus one million output tokens come to $30 at base rates of $5 and $25, which are the prices of Claude Opus 5. The same volume costs $15 when both sides are billed at half price: $2.50 for input and $12.50 for output. That 50% reduction for `claude-opus-5` comes from the Batch API.